Sofia, a program evaluator, has a folder of site visit notes and wants a one-page summary saved alongside them, without copying text in and out of a chat.

Claude Desktop version 4 or later, connected to Claude for Government, can work in her folders, though not everyone has this. If she does, she selects Project or folder under the message box and adds the folder. Claude asks whether it may change files there, and she selects Allow. She then describes the outcome: a one-page summary saved in that folder. Claude works through the steps on its own. By default, if it needs another folder, it asks her first. When it finishes, the summary is a file in her folder. If the option is missing, she asks her organization's owner.